Gate codes matter to a flower-delivery dispatcher, yet only some orders have one. The developer converting customer messages into jobs with Claude Haiku 5.5 needs a field that may be empty but doesn't get passed over when a code was given.

With structured outputs, the Claude Platform feature that makes output follow a JSON schema, Claude Mythos Preview and models numbered 5.5 or lower can skip an optional property listed before a required one. The fix is to mark all properties as required and allow `null` where the input might lack a value:

```json
{
  "type": "object",
  "properties": {
    "address": { "type": "string" },
    "gate_code": { "type": ["string", "null"] }
  },
  "required": ["address", "gate_code"],
  "additionalProperties": false
}
```

Each property that allows `null` counts toward the limit of 16 parameters with union types per request. Any properties that stay optional belong after the required ones.